**When a plugin marketplace re-sync has to be retried**

An Owner who selects **Re-sync** or **Check for updates** for a plugin marketplace in claude.ai organization settings, on a Team or Enterprise plan, may be asked to wait. The length of the pause is stated on screen as a number of seconds, and once those seconds have passed the Owner selects the same action a second time. The message that calls for this wait and retry reads **You synced recently**.